**A long report that stops before the end**

Priya, a market research analyst, uses Anthropic's `ant` command-line tool to have Claude draft long reports. Some drafts end early because the response hit a limit, so she pastes the partial text into a new request and asks for the rest.

Resumption replaces that workaround. Version 2.24.0 of the `ant` CLI, released on 2026-12-22, added API support for it. Continuing a response that stopped at a limit takes two steps: send the `resumption-2026-10-08` beta, and enable `resumption`.

The same release added server timeouts. The parameter `server_timeout_minutes` sets how long the server works on a request, so Priya can use it to choose that duration for her report jobs. She needs `ant` 2.24.0 or later for both additions.